**Q: I have to pitch another login button to my PM, who is skeptical. What does Claude sign-in get us in business terms?**

Sign in with Claude (currently in beta) offers three things. The first is new users: when people add a connector with a Verified listing, they can sign up for your product from inside Claude. The second is less drop-off at sign-up, since a newcomer uses the Claude account they already have and skips creating a separate login. The third is a single login everywhere, because the same account works from your connector and from your app or website. Tell your PM about the beta status as well: behavior can change, and it might not be suitable for production use.